Sending `ant` CLI commands to your own Claude Managed Agents server, started with Docker Compose, takes the server's local address and the server's own API key. That key is the `CMA_SERVER__API_KEY` value in the stack's `.env` file. It differs from the Claude API key, which the server uses for model calls. Change to the directory containing `.env`, then load the key into `ANTHROPIC_API_KEY` and the address into `ANTHROPIC_BASE_URL`:

```bash
export ANTHROPIC_BASE_URL=http://127.0.0.1:8400
export ANTHROPIC_API_KEY=$(grep '^CMA_SERVER__API_KEY=' .env | cut -d= -f2)
```